An engineer on a podcast show-notes tool saves each Claude reply for later editing. He has written a function that copies fields out of the reply one at a time into a dictionary, and he has to extend it whenever he wants another field.

That function is unnecessary with the Anthropic Python SDK. The message returned by `client.messages.create(...)` is a Pydantic model, a typed Python data object, and it has two conversion helpers. `message.to_json()` serializes the model to JSON, while `message.to_dict()` gives back a plain dict.

```python
import anthropic

client = anthropic.Anthropic()
message = client.messages.create(
    model="claude-opus-5-6",
    max_tokens=1024,
    messages=[{"role": "user", "content": "Draft show notes for an episode on beekeeping."}],
)
print(message.to_json())
print(message.to_dict())
```

He uses `to_json()` for the copy he stores and `to_dict()` where his own Python code expects an ordinary dictionary.